**How Anthropic's skills guide says to choose a testing approach**

The Complete Guide to Building Skills for Claude, published by Anthropic, advises authors to pick a testing approach that fits two things: the quality requirements of the skill and its visibility. The guide's reasoning is that audiences differ. A skill that a small team uses internally does not have the same testing needs as one deployed to thousands of enterprise users. The approaches on offer are manual testing in Claude.ai, scripted testing in Claude Code and programmatic testing via the skills API.